**Q: TestDino's MCP server shows as connected, but my agent has no TestDino tools. What now?**

Start a new chat. TestDino's troubleshooting advice explains that some clients attach MCP tools only at chat creation, so the server can connect without the tools appearing in a chat that was already open.

The TestDino README covers two other problems with its MCP server, the remote service linking AI agents to TestDino data. If authorization fails, sign in with the correct TestDino account. If project access is missing, reconnect with a token that has the correct scope. The suggested `health` check reports identity, connector scope and `projectId` values.